**Choosing an MCP transport in the Claude Agent SDK**

A transport is the protocol that an MCP (Model Context Protocol) server uses to communicate with your agent. The Claude Agent SDK offers several, and the server's own documentation tells you which one it supports. A command to run, such as `npx @modelcontextprotocol/server-filesystem`, means the server uses stdio. A URL means you connect with HTTP or SSE. The third case involves no outside server at all: when you write the tools yourself in code, you use an SDK MCP server.